Verity by Codacy carries its findings from one session to the next, according to its Claude marketplace listing. The plugin, described as a pair programmer for coding agents, catches logic errors, intent gaps and security flaws. In the listing's words, "What it catches feeds a knowledge base the next session builds on."